**`GET /api/health` and Grafana's identity endpoints**

`GET /api/health` is a Grafana endpoint that requires no auth, according to the grafana-api skill reference in Anthropic's claude-tag-plugins repository. Its response has this shape:

```
{"database":"ok","version":"..."}
```

The reference groups three more endpoints with it. `GET /api/user` returns the current authenticated user or service account, `GET /api/org` returns the token's current org, and `GET /api/frontend/settings` returns the instance config, such as the default datasource and feature toggles.